Automatic resume arrived for Code sessions in Claude Desktop v1.25927.0 (2026-08-04). It restarts a session that was interrupted because the computer went to sleep. The feature has one exception: when resuming isn't safe, the app shows a banner with a manual Continue button, and that banner appears in no other case. The user can also choose to continue the session in the cloud instead.